**Q: My whole method for picking research directions is gut feeling plus whatever my old advisor says when I manage to catch her over coffee. Does Claude have anything that would make this less haphazard?**

Yes, the Scientific Problem Selection skill for Claude addresses that situation. It is designed so that scientists don't have to rely solely on intuition or ad hoc mentorship. The skill collaborates with you on three kinds of work: identifying new problems, weighing a research direction's likelihood of success against its potential impact, and pivoting strategically when a project hits a roadblock. If you are torn between a safe direction and an ambitious one, for example, the success-versus-impact assessment is the relevant part. The skill is available in both Claude.ai and Claude Code.